Server-to-server service integrations with the Zoom REST API rely on an account token grant, and the value for that grant comes from the Server-to-Server OAuth app credentials in Zoom Marketplace. In the Zoom plugin for Claude (`partner-built/zoom-plugin` in Anthropic's knowledge-work-plugins repository), the REST API environment variables reference assigns this value to the `.env` key `ZOOM_ACCOUNT_ID`. Its requirement is tied to one mode, listed as "S2S OAuth mode", where S2S stands for Server-to-Server.